`cache_control` on a tool result turns on prompt caching for that result in the Claude SDKs' beta tool runner. It is particularly useful when a tool hands back a large amount of data that later API calls should find in the cache. A `search_documents` tool whose output is a long set of document search results is a typical case. In Python, for example, the marker is set on a `tool_result` block obtained from `runner.generate_tool_call_response()`, and the modified response is then passed to `runner.append_messages()`.

```python
block["cache_control"] = {"type": "ephemeral"}
```